**Lecture excerpt: an open protocol and a named list**

Today's example of standards-based integration is OpenTelemetry tracing on Claude Platform. The Claude API and the Anthropic SDK can trace Messages API requests, tool uses and Claude Managed Agents sessions. A trace is one request's full record, and a span is a single step in it.

Picture two circles, one inside the other. The outer circle holds every platform that accepts the OpenTelemetry Protocol, or OTLP. Anything in it can be a destination for Claude's traces. The inner circle holds the 19 partners that Anthropic names. They sit inside the outer circle without defining its edge.

Here is the inner circle, read from the end of the alphabet so you listen rather than recite: Splunk, Snowflake, Sentry, Raindrop, Pydantic Logfire, PostHog, New Relic, Mixpanel, LangSmith, Langfuse, Honeycomb, Grafana Cloud, Elastic, Dynatrace, Datadog, Databricks, Braintrust, Arize AI and Amazon CloudWatch Omni.

Notice how varied the members are. New Relic is described as an intelligent observability platform. Honeycomb calls itself an observability platform for the new shape of software. Mixpanel has a different emphasis: you send it Claude OTel traces and it ties them to your users. The same protocol serves all three.

A student asked last term how platforms this different can make sense of the spans. The API and the SDK use attributes from the GenAI semantic conventions, so a platform that supports those conventions can recognize the spans with no extra setup. Keep the two ideas separate. Accepting OTLP is what lets a platform receive the traces, and supporting the GenAI conventions is what lets it recognize them.

For next week, pick one partner and one non-partner observability tool, and find out whether the non-partner accepts OTLP.